**A request from another workspace on the Grid**

A retail group runs Slack Enterprise Grid with separate workspaces for merchandising, stores and engineering. Only engineering's workspace is paired with a Claude organization. Kenji, an engineering manager, noticed a merchandising analyst asking Claude for help in a channel shared between the two workspaces, and Claude responded.

Claude Tag, which brings Claude into Slack, allows this. On an Enterprise Grid where no other Claude organization is paired, people from unpaired workspaces can also invoke Claude in a channel shared with your workspace.

An Owner's restriction on who can use Claude applies to those people too. It is set on the **Advanced** tab of the **Slack** page, opened from the **Slack** row on the **Channels** tab under **Claude's access**. On Enterprise plans it is **Restrict to roles with Claude Tag access**; on Team plans it is **Restrict to your organization**, which applies outside Slack Connect channels.